**Showing Claude's reports while async calls are still running**

An application on Claude Platform may need to display what Claude says about a finished job even though another async tool call is in progress. Such text can come just before a `wait` call, and on some models it can then arrive as an empty `thinking` block. To give reports their own channel, tell Claude in the system prompt to pass them through a messaging tool and to use ordinary text when nothing is running. That tool, the send-to-user tool, belongs in `tools` from the first request, as the wait tool does.